**I heard the doc-coauthoring skill has Claude repeat the same six steps for every section of a document. Is that right?**

Yes. In Stage 2, Refinement & Structure, of the doc-coauthoring skill in Anthropic's anthropics/skills repository, each document section goes through six steps in this order:

1. **Clarifying Questions**: Claude asks what the section should include.
2. **Brainstorming**: Claude lists numbered options.
3. **Curation**: the user says what to keep, remove or combine.
4. **Gap Check**: Claude asks whether anything important is missing.
5. **Drafting**: Claude replaces the placeholder text with real content.
6. **Iterative Refinement**: Claude edits from the user's feedback until the user is satisfied.

The sequence is then repeated for the next section, so a design doc with four sections runs through it four times.